Writing an answer is only one of the activities that count against a claude.ai user's allowance. Reading the user's prompt counts too, as do processing files and thinking through the problem. All of these are tallied in small units of processed text called tokens, and tokens are the measure of the usage limit in Claude Chat and in Claude Cowork.